**Our support agent should only get browser access after a case escalates. I planned to send the browser tool's full definition at that moment, like we do for our custom tools. Same approach?**

That approach doesn't carry over. While `inline-tools-2026-09-15` is in beta, the browser use and computer use tools can't be supplied inline as a `tool_definition` inside a `tool_addition` block. Declare the browser use tool in `tools` from the start, with `"defer_loading": True` if it should begin hidden. A deferred tool is known to the request but stays out of Claude's context until it is surfaced. On escalation, append a system message that adds it by reference (Python):

```python
{"role": "system", "content": [
    {"type": "tool_addition",
     "tool": {"type": "tool_reference", "name": "<name declared in tools>"}},
]}
```

Claude Sonnet 5 doesn't support mid-conversation tool changes.